# Briefing: Where the Productivity Plugin's `start` Skill Gets Its Workplace Knowledge

**Subject:** The first-run memory bootstrap in the `start` skill of Anthropic's productivity plugin (anthropics/knowledge-work-plugins), which runs only when `CLAUDE.md` and `memory/` don't exist yet.

**Primary input.** The bootstrap starts from the user's actual task list. The skill regards it as the best source of workplace language because real tasks contain real shorthand. Claude asks where the todos are kept and suggests three possibilities: a notes file, a local file (TASKS.md and todo.txt are the examples), or an app (Asana, Linear, Jira, Notion and Todoist are the examples).

**Optional input.** After decoding the task list, Claude offers a comprehensive scan, explaining that it takes longer but yields much richer context. If the user chooses it, Claude draws on the available MCP sources. From calendar it gathers meetings and attendees, from documents the recent docs and collaborators, from email the sent messages and recipients, and from chat the recent messages, channels and DMs.

**Handling of scan findings.** Claude compiles a braindump of the people, projects and terms it found and sorts it into three confidence groups. High-confidence findings are labeled "Ready to add" and offered for direct addition. Findings labeled "Needs clarification" become questions for the user, while those labeled "Low frequency / unclear" are noted for later.

**Outcome.** When the memory files are written, Claude reports how many items `TASKS.md` holds and how many people, terms and projects are in memory. The report also says the dashboard can be opened in the browser.